The two-step chaining approach is a way to fix constraint violations, the cases where Claude breaks rules set out in a complex prompt. The first request sends Claude the original prompt with all of its constraints, and the developer accepts that the result will be imperfect. The second request asks Claude to revise that result using specific, focused instructions, such as finding and removing all emojis from an article.